# Worked example: a channel manager sets up Claude Tag for a payments team

Priya's organization is on the Enterprise plan and uses Claude Tag, which brings Claude into Slack. An Owner named her channel manager for the payments team's channel, so she can set up Claude there without being an Owner.

**Getting in.** The role requires Priya to be a member of that channel in Slack, and she is. She finds a reply from Claude and selects **Configure**, which opens the channel's tabbed Configure page on claude.ai.

**Choosing a model.** The **Default model** setting is on **Inherit**, meaning that new threads use the workspace or organization default. Priya picks a different model for new threads to start on. Her choices are limited to models her organization allows.

**Adding code.** The organization's access bundles, which hold items such as credentials and repository grants, already give the channel one repository. The team wants two more. Priya's GitHub account is an admin of the first, so she adds it. On the second she isn't an admin, and a channel manager can add only repositories where their own GitHub account has that role, so she can't add it.

**Connecting a service.** Priya adds a credential for the team's monitoring service to the bundle Claude created for the channel. Claude allows the host that credential uses at the same time. A teammate then asks her to allow an unrelated domain directly. She declines, because adding a credential is the only way a channel manager affects a bundle's domains or rules.